A clinic director watches her doctors stay late typing up visits and wonders whether software could write the notes while patients talk. KPMG's Todd Lohr pointed to such a capability, ambient listening, in a November 2026 interview with Anthropic. He described it as an emerging capability that can generate clinician notes directly from patient conversations, and said physicians told KPMG this type of tool could give them back hours each day. Clinicians remain firmly in the loop, he added, and each hour spent with patients instead of systems can improve care. Lohr attached a warning: the same technology can create security and safety challenges, and some people will use it for nefarious reasons. He said the industry must look honestly at how it is used and create a responsible, safe, and secure framework for deploying it.